**MCP extension identifiers across lifecycle stages**

An extension identifier in the Model Context Protocol (MCP) is the unique `{vendor-prefix}/{extension-name}` string that names an extension, for example `io.modelcontextprotocol/oauth-client-credentials`. The identifier does not change when the extension's stage changes. An extension that moves from Experimental to Beta, or from Beta to Stable, keeps the identifier that it had before the move.